**Our repo has a shared CLAUDE.md, but I want a few instructions just for me on this one project. Where do those go, and will Claude Code keep them out of git?**

Use a file named `CLAUDE.local.md` in the project root. It holds your private preferences for that project, and Claude Code loads it alongside the project's `CLAUDE.md`, so the shared instructions still load.

Two steps are up to you: create the file manually, and add it to `.gitignore` so it stays out of your commits. Preferences that should apply in every project on your machine belong in `~/.claude/CLAUDE.md` instead.